Overpaying and underperforming are both possible outcomes of picking a Claude model from an extreme of the range. When two tiers nearly max out a task set, the higher one adds cost without adding results: on one such coding subset, Claude Fable 5.1 was equaled by the next tier down, at that tier's default effort, for far less money. Going very cheap sacrifices accuracy. On knowledge questions, a markedly less accurate and much cheaper result than that second tier's came from the smallest model, which is suited to bulk checkable work rather than long agentic loops.